**`left_click` and `right_click` inputs (Claude Messages API browser toolset)**

`left_click` and `right_click` in the Claude Messages API browser toolset accept the same three input fields. `target` is a `BrowserClickTarget`, either a viewport coordinate or an element reference. `tab_id` is optional. `modifiers` is an optional string giving a modifier key chord held for the duration of the action, such as "shift", "ctrl+shift" or "cmd+alt". A shift-click on a referenced element uses this input:

```json
{
  "target": {"type": "ref", "ref": "ref_7"},
  "modifiers": "shift"
}
```